**Separating user-prompted results from task-notification followups**

Not every result in a Claude Agent SDK for TypeScript session answers a user's prompt, since some are `task-notification` followups. Telling the two apart requires knowing which message triggered the result. Release 0.2.126 made that visible by forwarding the triggering message's `SDKMessageOrigin` onto both kinds of result message, `SDKResultSuccess` and `SDKResultError`, in a field named `origin`.